**Q: I changed the project in `sentry-config.json` for the Sentry triage quickstart. I believe re-running the setup script is enough to update the scheduled runs. True?**

True, provided `.env` has a deployment ID. In Anthropic's claude-quickstarts Sentry example, re-running `./agents/setup.sh` first publishes agent changes with `ant apply`. When `.env` contains a deployment ID, it then runs `deploy.py`, which calls `deployments.update`.

That call re-pins the Managed Agents deployment, the scheduled bundle that starts sessions, to the latest agent version. It also sends the environment ID, `vault_ids` and the first message, because a deployment keeps the ones it was created with. The resend matters after you recreate a vault or environment, or change the org or project in `sentry-config.json`.